The campaign-plan skill in Anthropic's Marketing plugin names five types of campaign objective and the measures for each:

- **Awareness**: reach, impressions, share of voice
- **Consideration**: content engagement, email signups, webinar attendance
- **Conversion**: signups, demos, purchases, pipeline
- **Retention**: churn reduction, upsell, NPS (Net Promoter Score)
- **Advocacy**: referrals, reviews, UGC (user-generated content)

They correspond to increasing visibility, driving engagement and education, generating leads or sales, re-engaging existing customers, and turning customers into promoters.